**Q: Checking before I deploy: Claude Security on Foundry wants three models, each deployed under the model's own name?**

Correct. The Claude Security plugin's GitHub Action on Microsoft Foundry needs these deployments, named exactly so:

- `claude-fable-5-2`: Claude Fable 5.2 runs the scan unless the `model` input names another model.
- `claude-sonnet-5`: Claude Sonnet 5 runs supporting steps and auto mode's classifier, which checks the scan's commands.
- `claude-opus-4-8`: Claude Opus 4.8 is the fallback in a Fable scan.

Accept the Marketplace terms when you make the first deployment.